**Which titles go to nda-review and which to vendor-agreement-review?**

The routing table in `/commercial-legal:review`, a skill of the Commercial Counsel plugin in Anthropic's claude-for-legal repository, matches document titles to review skills. A title containing Non-Disclosure, NDA or Confidentiality Agreement goes to nda-review, with one condition: the document has to be the main agreement. A title containing Master Services Agreement, Professional Services, Statement of Work or Consulting Agreement goes to vendor-agreement-review. So a standalone "Non-Disclosure Agreement" is sent to nda-review, while a "Consulting Agreement" is sent to vendor-agreement-review.